Consider a penalty score in a hillclimb eval whose raw values reach 100 and where a drop is good news. Two defaults would misdescribe it: a float criterion is assumed to be bounded at 10 (a binary one at 1), and delta colouring treats higher as better. Both are corrected on the criterion's `Metric` object in the hillclimb/v2 `state.json`, by setting `scale` to 100 and `better` to `"lower"`.

```json
{ "id": "penalty", "kind": "float", "scale": 100, "better": "lower" }
```